A pest control company's developer typed the dispatch service's key from a phone screen, half expecting an error if a character was wrong. The request to store it for Claude succeeded, and she wants to know whether that proves anything.

It proves that the credential now exists in the Claude Tag Bundle, not that the key works. The Claude Tag API, which is in beta and open to Claude Enterprise organizations only, doesn't try the secret against the service when a credential is created. The test is to wait about a minute and then ask Claude to use the service, for example by requesting today's first appointment. That has to happen in a Slack channel where the Bundle is attached, since those are the places where Claude uses the Bundle's credentials.